A graduate researcher told Claude Code to always allow a download site in the sandbox, then changed her mind halfway through a session. She would rather not restart.

With Claude Code 2.1.353 she doesn't have to: in foreground sessions, a sandbox site's "always allow" ends as soon as she deletes its rule in `/permissions`.

The release made other sandbox changes that she may meet. `/background` now asks first when a running sandboxed command would lose its network access. Claude Code asks for approval when a gateway's managed settings turn on `sandbox.autoAllowBashIfSandboxed`. And a new shortcut, `ctrl+x d`, denies a blocked site or command and goes on to the next prompt.